`client.organization.workspaces.members` groups three Admin API methods in the Anthropic Python SDK for Claude Platform workspace membership: `add`, `update` and `remove`. All of them need Admin API credentials, and their first positional argument differs. For `add` it is the `wrkspc_` ID, with the user passed as `user_id=`. For `update` and `remove` it is the `user_` ID, with the workspace passed as `workspace_id=`.

```python
import anthropic

client = anthropic.Anthropic()
members = client.organization.workspaces.members

members.add(
    "wrkspc_01JwQvzr7rXLA5AGx3HKfFUJ",
    user_id="user_01WxYzAbCdEfGhJkMnPqRsTu",
    workspace_role="workspace_developer",
)
members.remove(
    "user_01WxYzAbCdEfGhJkMnPqRsTu",
    workspace_id="wrkspc_01JwQvzr7rXLA5AGx3HKfFUJ",
)
```